Five default branches are available when Claude offers a lawyer options at the end of a Privacy Impact Assessment: draft the X, escalate, get more facts, watch and wait, something else. Claude is not bound to that list. It is told to start from those five and adapt the choices to the work just produced. These branches form the next-steps decision tree that closes the `pia-generation` skill, part of the `privacy-legal` plugin in Anthropic's `claude-for-legal` repository.